**Design note: one log record for refused linked billing requests**

*Context.* Our service bills customers' Claude organizations through linked billing (Claude Platform OAuth, beta) and calls both `/v1/messages` and `/v1/chat/completions` on the Claude API. We want one log record per refusal.

*Always stored.* The HTTP status, the whole `error.message`, and the request ID. A request that the API refuses before Claude starts a reply bills no one, so these records carry no charge.

*Where the fields come from.*

| Field | `/v1/messages` | `/v1/chat/completions` |
| --- | --- | --- |
| Request ID header | `request-id` | `x-request-id` |
| Linked billing error code | `error.details.error_code` | Not sent |
| Error type, such as `billing_error` | `error.type` | `error.code` |

A `/v1/messages` refusal looks like this:

```json
{
  "type": "error",
  "error": {
    "type": "billing_error",
    "message": "...",
    "details": {
      "error_code": "linked_organization_spend_limit_reached"
    }
  }
}
```

*Decision 1: the error code is optional.* The linked billing `401` and `503` errors have none. On `/v1/messages` we classify them by status and `error.type`.

*Decision 2: classify `/v1/chat/completions` refusals by status and `error.code`.* There, `error.type` is `invalid_request_error`, which tells us little. The two `402` errors look alike on this endpoint, as do the `403` errors, so whoever investigates has to go through every cause that fits the status.

*Decision 3: don't choose the parser by endpoint alone.* A `401` for an access token arrives in the `/v1/messages` form with the `request-id` header on both endpoints. A parser that reads only `x-request-id` for `/v1/chat/completions` would lose the ID of that error.